A gym chain's workout-plan writer runs on Azure, and the identity team has not yet decided whether it will receive the older or the newer Microsoft token format. The developer would like to write down the part of the Claude access rule that is safe to settle now.

Under Workload Identity Federation, a federation rule matches claims in a Microsoft Entra token. The `oid`, `sub` and `tid` claims carry the same values in v1.0 and v2.0 tokens, so matches on them work with either version. `oid` and `sub` hold the managed identity's object ID, and `tid` holds the tenant ID.

```json
"claims": {
  "oid": "<OBJECT_ID>",
  "tid": "<TENANT_ID>"
}
```

Other values have to wait for the decision. The issuer URL, the `aud` value used for `audience`, and the client ID claim (`appid` in v1.0, `azp` in v2.0) depend on the version.